**An agent that keeps trying forbidden actions**

Ingrid runs an unattended maintenance agent and has blocked several commands and tools. Her logs were full of wasted turns in which Claude tried a blocked action, was refused and looked for another route. As a workaround she pasted the whole block list into every prompt.

The Claude Agent SDK for TypeScript handles this in `auto` permission mode. Version 0.3.353 changed `auto` mode to show Claude the block rules from settings and the `disallowedTools` patterns, so that Claude runs into them less often. The change applies on every provider.

Ingrid upgrades to 0.3.353 or newer, uses `auto` permission mode and keeps her rules in settings and in `disallowedTools`. The release promised fewer collisions, not none, so she leaves her handling for refused calls in place. The change was made for `auto` mode specifically.